Owen set up one large server for six developers' Claude Code tasks and allowed eight to run at once. One developer's tasks start promptly, yet everyone else's wait in the queue although the machine is mostly idle.

The cause is the ownership rule in Claude Code self-hosted environments (public beta on Team and Enterprise plans, off by default). A runner, the process that executes sessions, serves one owner at a time. The first session it picks up locks it to that session's owner, and `--capacity` limits concurrent sessions for that owner only.

Raising `--capacity` will not help the other five. The minimum fleet size is the number of owners expected to be active at once, counting users and also Claude Tag agents, which own the sessions started from Slack channels. Six active developers plus one active agent call for at least seven runners.